**The formatting note pasted in every Friday**

An engineering manager keeps a text file of rules for her weekly status report: five bullets, risks first, neutral tone. Each Friday she opens the file and pastes it into Claude above her notes.

A skill does that job. Skills in Claude are saved instructions for work that is done the same way every time, and that includes a tone or format wanted on demand. They are among the options in the + menu. With her report rules saved as a skill, the text file is no longer needed for the Friday routine.

Some tasks are easier to show than to describe. On most paid plans, she can also record herself doing a task once in the Claude desktop app and keep the result as a skill. Recording depends on both conditions: an eligible paid plan and the desktop app.